# How to change an agent's toolset while a slow call is out

A deployment agent on the Claude Messages API gains a `deploy` tool partway through a conversation and loses it once a rollout starts. The rollout takes minutes, so it uses async tools: a running result (`status: "running"`) right away and a late result for the same call at the end.

1. **Define the tool with a `tool_addition` block.** A custom tool introduced this way can have async calls.
2. **Confirm that the call can be async.** Server tool calls, MCP connector calls and calls made through programmatic tool calling cannot. Those features may still appear in the same request, and thinking blocks in earlier responses are supported. The `thread` field has limits of its own.
3. **Withdraw `deploy` with a `tool_removal` block.** The rollout's call goes on accepting late results.
4. **Leave the wait tool in place.** Claude calls it when nothing remains to do or say until a result arrives. A request with a running or late result returns a 400 error unless the wait tool is available after the last message.
5. **Send the outcome at the end of `messages`.** That position usually leaves the prompt cache intact. The cache can be invalidated from the previous result on if the last response was empty or left out, or from the call's latest result before a `compaction` block if the response just ended at one.
6. **Trim history carefully.** Keep the messages before a `compaction` block at which the rollout was still running, even once it ends, because without them a request with a later result of that call gets a 400 error. They can be dropped when a later block has a summary and no call was running at it. Dropping them undoes the `tool_addition` and `tool_removal` blocks among them.